An online furniture store exports 900 customer chats to test its Claude shopping assistant. The developer sends them to the product owner for approval, and the owner reads the first twenty and replies "looks fine."

That approval says little about the other 880. The `/claude-api build-eval` workflow asks the app's owner to sign off on the inputs of an eval, the graded test set that the app is run against. Well past a hundred inputs, people don't actually review them all, which defeats the point of the sign-off.

If the store keeps the large set, the review is split in two. The owner reads a stratified sample, meaning cases drawn from each kind of chat, such as returns, delivery and sizing, instead of just the top of the file. Programmatic checks then cover the remaining cases that nobody reads.